**Q: How fast does a site have to report a protocol deviation under the clinical-trial-protocol skill's template, and who gets told?**

No fixed deadline is given. In the example text of `FDA-Clinical-Protocol-Template.md` (clinical-trial-protocol skill, Anthropic's anthropics/healthcare repository), the number is a placeholder for the protocol writer to fill. The site investigator must use continuous vigilance to identify and report deviations "within <specify number> working days of identification of the protocol deviation, or within <specify number> working days of the scheduled protocol-required activity." Every deviation must be addressed in the study source documents. It must also be reported to the Program Official of the NIH Institute or Center (IC) and to the Data Coordinating Center or sponsor, both of which are likewise placeholders to be named.